**The pull request template of claude-code-playground**

Anthropic's GitHub repository anthropics/claude-code-playground is a collection of Claude Code setups, skills and demos maintained by the Anthropic DevRel team. It is not an official Anthropic product, and it is not accepting outside contributions yet. Issues and pull requests from outside Anthropic may be closed without review.

The repository keeps a pull request template at `.github/pull_request_template.md`, divided into three sections. Summary asks what the pull request adds or changes, in a sentence or two. Directory asks which directory the entry lives in, with `claude-code/hooks/<name>/` given as the example. Pre-flight is a list of seven checkboxes, and it points to `_template/PREFLIGHT.md` for the full checklist.

Several of the pre-flight checkboxes describe what a pull request must leave out. The first reads "Public models only; nothing unreleased is used or mentioned". An entry therefore fails that check by mentioning something unreleased, even if it never uses it.

The second and third checkboxes list internal and sensitive material. One bars internal codenames, go-links, internal URLs, Slack links and employee-only docs. The other bars secrets, internal email addresses, customer data and internal metrics.

The last checkbox concerns automation instead of content: "No automation added that pushes to, or opens PRs against, the public repo". Both actions are ruled out, so a pull request cannot add automation that pushes to the public repository, and it cannot add automation that opens pull requests against it.